The Makefile of a ham-radio logging project has targets for linting and tests, and its author would like one more that reports how many Claude tokens the repository's `CLAUDE.md` file holds. Writing a separate program for a single number seems excessive.

The `ant` command-line tool has a subcommand for this, `ant messages count-tokens`, the CLI route to token counting on the Claude API. The complete command for the file is:

```sh
ant messages count-tokens --model claude-opus-5-6 \
  --message '{role: user, content: "@./CLAUDE.md"}' \
  --transform input_tokens -r
```

`--model` takes the ID that inference will use, `claude-opus-5-6` in this case, since token counts are specific to each model. `--message` supplies a `user` message whose content points at the file with `@` and its path. The last line names `input_tokens`, the response field that holds the count.